When a script in a Claude Managed Agents session with async tools gets an error on a new call, and is then ended after trying one more, the session may have reached its session budget cap. At the cap, the first attempted call returns an error and does not run. A further attempt leads the server to end the script, after waiting until the calls that the script still has open get their results. Managed Agents is a beta feature.